The `dialogExpiry` setting in Claude Code, a deadline for dialogs such as those forwarded to a remote client, has a wider reach on v2.1.236 or later. On those versions it also applies, in some sessions, to the mid-session Fable usage-credits consent prompt. The result of a missed deadline depends on the dialog. For the Fable prompt, Claude Code ends the turn. For the other dialogs under the deadline, Claude Code cancels the dialog and continues with its no-action default.